Changing one axis label should take seconds, yet a data analyst at a utility company finds herself typing a full request to a chat tool and waiting for it to rewrite the script. She asks whether any assistant lets people fix small things by hand.

Bridgewater Associates built that option into its Investment Analyst Assistant, a then-upcoming tool using Claude on Amazon Bedrock. Aaron Linsky, CTO - AI/ML at Bridgewater, said in September 2023 that the assistant enables the editing of code in place, "which lets our analysts choose when to leverage Claude, or when to make the simple change themselves." He named two effects: quicker loops, and an assistant that can iterate on the updated codebase, so it works from code that includes the analyst's edit. In Linsky's view, this was "something that many other chat-style assistants simply don't offer."